Kwame maintains a release skill for his open-source library and wants it started only by a person. He marked it `disable-model-invocation`, so an attempt by Claude to invoke the skill is refused. His remaining worry is that Claude, once refused, might carry out the same steps on its own.

Claude Code 2.1.222 (August 4, 2026) improved the refusal for this case. When Claude tries to invoke a skill with `disable-model-invocation`, the refusal now tells it to ask the user to run the skill instead of replicating its workflow.

The change was to the instruction Claude Code gives Claude at the moment of refusal. For Kwame, the intended path is that the request comes back to him, and he runs the release skill himself when he is ready.